Agent Skills, folders of instructions, scripts, and resources that Claude loads dynamically, came in two kinds at their beta launch on October 16, 2025. Anthropic-managed Skills are prebuilt and cover PowerPoint (.pptx), Excel (.xlsx), Word (.docx), and PDF files. Custom Skills are a developer's own, uploaded through the Skills API at the `/v1/skills` endpoints to package domain expertise and organizational workflows. Skills need the code execution tool enabled.